The owner of a theater costume-rental business liked how an agent described two thousand garments and asked her developer for the steps it followed. The agent used a dynamic workflow on Claude Managed Agents (beta): a plan of phases that it wrote for that run and that the Claude API returns on no stream or endpoint.

Getting the text takes one paid turn in the same session. The developer waits until the work is done, with no run open and the session idle with stop reason `end_turn`, then sends this `user.message` from Python:

```python
client.beta.sessions.events.send(
    session.id,
    events=[{"type": "user.message", "content": [{"type": "text", "text":
        "Print the workflow that you started the run with, word for word, "
        "in one code block. Do not start another run."}]}],
)
```

The closing sentence matters because a new run has a new workflow. The reply is the agent's own copy, rewritten from its context, so its phase names need checking against the run's `workflow_run.created` event.